# The order of work when creating a skill

A skill is a package of instructions and optional bundled files that extends Claude's capabilities for a specific domain or task. The skill-creator skill, published in Anthropic's financial-services GitHub repository under the financial-analysis vertical plugin, sets out six steps for building one. They are to be followed in order, and a step is skipped only if there is a clear reason why it does not apply.

1. **Understand** the skill with concrete examples.
2. **Plan** the reusable contents: scripts, references and assets.
3. **Initialize** the skill by running init_skill.py.
4. **Edit** the skill, which means implementing the resources and writing SKILL.md.
5. **Package** the skill by running package_skill.py.
6. **Iterate** based on real usage.

No script runs until the third step. The work begins with understanding how the skill will be used, and that understanding can come from either of two places: examples that the user gives directly, or generated examples that are validated with user feedback.

During this first step the builder puts questions to the user. They cover what functionality the skill should support, examples of how it would be used, and what a user would say that should trigger it. The guide warns against putting too many questions in a single message, because that overwhelms users. The most important questions go first, and follow-ups come as needed.

Step 1 has its own condition for skipping: the skill's usage patterns must already be clearly understood. The step remains valuable even when the work concerns an existing skill. It concludes once there is a clear sense of the functionality that the skill should support, at which point planning of scripts, references and assets can start.